Before a release, Yuki wants Claude Code to apply tougher checks, but during ordinary work she wants those checks switched off. Creating or deleting one file would be the easiest switch.

The plugin-dev hook-development skill describes a flag-file pattern for a temporarily active hook, meaning an event-triggered script that activates only under a condition. The script looks for a marker file in the project root and exits early when the file is missing:

```bash
#!/bin/bash
# Only active when flag file exists
FLAG_FILE="$CLAUDE_PROJECT_DIR/.enable-strict-validation"

if [ ! -f "$FLAG_FILE" ]; then
  # Flag not present, skip validation
  exit 0
fi

# Flag present, run validation
input=$(cat)
# ... validation logic ...
```

Exit code `0` means success, so with no flag the hook skips validation. When `.enable-strict-validation` exists, the script reads its JSON input with `input=$(cat)` and runs the validation logic.